The view-pdf skill belongs to the pdf-viewer plugin in Anthropic's GitHub repository anthropics/knowledge-work-plugins. It is an interactive PDF viewer that gives Claude access to a local PDF server, which renders documents in a live viewer. Inside that viewer the user and Claude can annotate, highlight, stamp, fill form fields, place a signature or initials, and review markup together, with real-time visual feedback on each change.